Hierarchical ticket classification with Claude offers greater nuance and accuracy as its advantage. In this design, intents sit in a tree and classifiers operate at each level. Because each parent path can have a different prompt, classification becomes more targeted and specific to its context. That can lead to improved accuracy and to more nuanced handling of customer requests.